**`input_tokens_per_minute` and `input_tokens_per_minute_cache_aware` (Claude API)**

`input_tokens_per_minute` and `input_tokens_per_minute_cache_aware` are two rate limiter types in the Claude API's workspace rate limits, both values of `WorkspaceRateLimitType`. They treat cache reads, meaning input tokens read from the cache, differently. The `input_tokens_per_minute` type counts every input token, cache reads included. The `input_tokens_per_minute_cache_aware` type does not count cache reads.